**Reading one page of Message Batches and its cursor in Python**

To handle a single page of a Claude API list, keep the object that the list call returns and read from it. In the Anthropic Python SDK, the page's items are found in `first_page.data`, and the cursor for the next page is in `first_page.last_id`. The async client needs `await` on the list call, and the synchronous client doesn't.

```python
import asyncio
from anthropic import AsyncAnthropic

client = AsyncAnthropic()


async def main() -> None:
    first_page = await client.messages.batches.list(limit=20)
    print([batch.id for batch in first_page.data])
    print(first_page.last_id)


asyncio.run(main())
```